An automation engineer is describing the parts of a liquid handling robot in a converted data file and is unsure whether a part's name field should hold its serial number.

It should not. In the Allotrope Simple Model (ASM), a JSON-based standard for instrument data, an instrument's sub-components go in the `device document` array of the device system document. The schema overview in the instrument-data-to-allotrope skill of Anthropic's bio-research plugin lists four fields for each sub-component:

- `device type`: a standardized type, such as "liquid handler probe head"
- `device identifier`: a logical name, such as "Pod1", not the serial number
- `equipment serial number`: the component's serial
- `product manufacturer`: the component's vendor

The engineer writes "Pod1" as the identifier and records the part's serial separately in `equipment serial number`.